**Q: Is there one place that tells me which parts of MCP are on their way out? And is that list the official record?**

Yes to the first, with a qualification on the second. The Model Context Protocol (MCP) specification keeps a Deprecated Features registry that lists every feature currently in the Deprecated state under the feature lifecycle and deprecation policy, which is SEP-2596. Each row gives the feature, the proposal that deprecated it, the revision in which it was deprecated, the migration path and the earliest removal.

The registry is a derived view, though. The normative records are the per-feature deprecation notices and the changelog entries, and the registry is kept consistent with them. Use the registry for a quick overview, and cite the notice or changelog entry when you need the authoritative text.